**Q: I thought calling Claude on Azure from Python meant hand-rolling HTTP requests. Does the `anthropic` package have a client for Foundry?**

It does. Anthropic's Python SDK includes `AnthropicFoundry`, a client class for Claude in Microsoft Foundry. With API key authentication, give it your key and your Foundry resource name, then call `client.messages.create`:

```python
import os
from anthropic import AnthropicFoundry

client = AnthropicFoundry(
    api_key=os.environ.get("ANTHROPIC_FOUNDRY_API_KEY"),
    resource="example-resource",
)

message = client.messages.create(
    model="claude-opus-5-6",
    max_tokens=1024,
    messages=[{"role": "user", "content": "Hello!"}],
)
print(message.content)
```

Swap `example-resource` for your own resource name. The `model` value is your deployment name, which defaults to the model ID, so if you chose a custom name, use it in place of `claude-opus-5-6`. Keep the key out of version control.